Chunk context written by Claude for embeddings does not have to be generated again for keyword search. In the Claude Cookbook's contextual retrieval guide (September 13, 2024), that context already sits in the `metadata` of `ContextualVectorDB`, the Python vector store used for semantic search, and the Elasticsearch BM25 index is built directly from it through `es_bm25.index_documents(db.metadata)`. One set of descriptions therefore serves both retrievers in the hybrid pipeline. The helper that does this is `create_elasticsearch_bm25_index`:

```python
es_bm25 = create_elasticsearch_bm25_index(db)
```